A language-tutoring app needs a tutor agent, a run for each lesson, and a place to keep what the tutor learns about a student. The developer works in Python on the backend and TypeScript for an admin tool, and both call Amazon Bedrock. She has seen resource names in general guides and wants to know which ones apply.

For Claude Managed Agents on Amazon Bedrock (beta), the SDK supports three resources. Agents are at `client.beta.agents`, and sessions are at `client.beta.sessions`. Memory stores are at `client.beta.memory_stores` in Python and `client.beta.memoryStores` in TypeScript. These names are the ones to use on Bedrock, even where another Claude Managed Agents guide shows something different.

Her tutor maps to an agent, each lesson to a session, and the student notes to a memory store. On Bedrock a store is not mounted as a directory, so she adds `memory_toolset_20261030` to the agent's tools.